**How granular is IAM for Claude workspaces on AWS compared with Google Cloud?**

Claude Platform on AWS works at the level of one workspace. An identity and access management (IAM) policy that names a workspace's Amazon Resource Name (ARN) grants or denies access to that workspace. The Claude Console is the caveat: a Console session covers the whole organization, and some Console pages bypass IAM checks.

Claude Models on Google Cloud (Anthropic managed) works at the level of the project. You grant IAM roles on your Google Cloud project, so a role applies to every workspace in that project. With staging and production workspaces in one Google Cloud project, a granted role reaches both, whereas an AWS policy can name just one workspace's ARN.